Marcus, a support engineer, often gets replies from Claude Code with links hidden behind friendly text such as "setup guide". He wanted to see where a link led before opening it, and he was never sure which parts of the screen responded to a click.

Two additions in Claude Code 2.1.353 (December 18, 2026) address this. Both work in fullscreen, and neither is available on third-party providers. The first is tooltips that show a link's address on hover. The second is a hand pointer over buttons and links, which was added for the Ghostty, kitty and foot terminals.

Marcus uses foot, so he gets both. In fullscreen he rests the mouse on a link and reads the address in the tooltip, and the pointer turns into a hand over buttons and links.